Idris manages an IT help desk and has one target: no request should sit in the queue for more than a day. Right now he checks the queue himself every few hours and nudges whoever is free.

In Claude Tag he can make Claude the owner of that outcome. Owning an outcome is a kind of standing responsibility, a job that Claude works on in a channel over days or weeks without being prompted each time. It fits a specific thing to accomplish or maintain, such as a queue kept under a day old or a migration finished by quarter end.

Claude watches what affects the outcome and acts on the parts it can move. The parts that need a decision come back to Idris, along with a recommendation. He sets it up by documenting his standard process and giving it to Claude with automatic replies on.